Retaining a few original messages behind a summary, perhaps as a safeguard against lost detail, backfires when those messages were among the ones summarized. The model gets that content in condensed form and again word for word. If it is a model with preserved thinking, which checks replayed thinking against the conversation before it, thinking from the re-sent messages onward is invalidated. Such a request can go through without any error. With Claude API on-demand compaction (beta `compact-2026-09-04`), the rule is therefore to drop every message the compaction request carried when adopting the `compaction` block.